**Q: Does the spend cap bound the total PR Steward can ever spend on one pull request?**

Not strictly. A repository's spend cap, set in its **Edit** dialog on the **Claude Ship** page, makes PR Steward stop on the pull request where the cap is reached. The total for that pull request can still exceed the cap in three ways.

First, spend can pass the cap before PR Steward stops. Second, a person with write access can start PR Steward again, and it then has the full cap available. Third, when PR Steward works on a pull request for more than about a week, it can start a new cloud session, and the full cap applies again at that point.